**The skip option in /demand-intake**

`/demand-intake`, the pre-drafting skill for demand letters in Anthropic's claude-for-legal repository, lets the user decline its strategic block of questions on leverage, BATNA (best alternative), tone and privilege filters. When that block is triggered, the skill instructs Claude to offer three choices. **Answer now** walks the whole block in about 5-7 minutes. **Answer partial** covers only the subset the user feels prepared for. **Skip** proceeds with the core block alone. Claude is also told to warn that most of the pre-writing value lives in the strategic block and that skipping it produces a thinner draft.